A support engineer named Tomás is reading saved JSON from a customer's integration. Two long identifiers appear in one object, and he is unsure which names the stored secret and which names its container.

The object came from the Claude API's Update a Credential endpoint, `POST /v1/vaults/{vault_id}/credentials/{credential_id}`, a beta call sent with `anthropic-beta: managed-agents-2026-04-01`. What it returns is marked `"type": "vault_credential"`, meaning a credential stored in a vault. A sample response shows the two identifiers like this:

```json
{
  "id": "vcrd_011CZkZEMt8gZan2iYPQfSkw",
  "type": "vault_credential",
  "vault_id": "vlt_011CZkZDLs7fYzm1hXNPeRjv"
}
```

Here the credential's own `id` begins with `vcrd_`, and the `vault_id` of the vault that contains it begins with `vlt_`. When Tomás rebuilds the request, the `vlt_` value goes in the `vault_id` position of the path and the `vcrd_` value goes in the `credential_id` position.